Suppose a company's identity provider already issues short-lived JSON Web Tokens to its services. One of those tokens can serve as the app's credential toward `auth.claude.com` in the Sign in with Claude beta on Claude Platform, provided that its `aud` claim matches the **Expected audience** listed for the app under **Client authentication**. A JWT used this way is called a client assertion.